One badly scoped query on a production ERP database can cause a plant outage, so direct access to the live database is ruled out. The safe route is a replica or a read-only view, with the view created by the customer's database administrator (DBA), whose sign-off is always required; asking for schema-wide access is avoided. On-prem legacy systems often offer no other path, and this one can beat an API by exposing history the API leaves out. Claude for Manufacturing's custom-connector skill ranks it as Tier 4 of its seven-tier access ladder.